**Tracing a plugin failure back to the `plugins` option**

Suppose a directory or archive passed in the TypeScript Agent SDK's `plugins` option has a nonexistent path or an invalid manifest. The `plugin_errors` entry on the init message, `SDKSystemMessage` (Agent SDK v0.3.283 or later), then gives no plugin name. Identify the item by `path`, an absolute location supplied only for this kind of failure; if you gave a relative path, it was resolved against `cwd`. The entry's `plugin` field holds a positional tag like `inline[0]`.

```typescript
import { query } from "@anthropic-ai/claude-agent-sdk";

for await (const message of query({ prompt: "Hello" })) {
  if (message.type === "system" && message.subtype === "init") {
    for (const err of message.plugin_errors ?? []) {
      if (err.path) console.error(err.path, err.plugin, err.message);
    }
  }
}
```